**Q: Where are my missing weekly reports? I paused the Managed Agents deployment for three weeks, resumed it, and expected three catch-up sessions.**

They won't arrive. In Claude Managed Agents (beta), UnpauseDeployment does no backfill: the firings that fell inside the pause are skipped, and the cron schedule resumes at its next occurrence.

```
POST /v1/deployments/{deployment_id}/unpause
```

For a weekly deployment, the next scheduled session is the one created at the next weekly slot after you unpause. If you want a report sooner, trigger a run by hand with `POST /v1/deployments/{deployment_id}/run` (RunDeployment), which starts immediately. That call also works while a deployment is paused, so during a future pause you can use it for any week that you don't want to miss.